While reviewing a colleague's pull request, Mei notices that the request adding an employee to a group in their Claude Enterprise organization carries no version line among its headers. She wonders whether to block the merge.

She doesn't have to on that ground. The Claude API's Add RBAC Group Member endpoint (`POST /v1/organizations/rbac_groups/{rbac_group_id}/members`), which adds a User to an RBAC Group, accepts `anthropic-version` as an optional string header. If the team prefers to send it, the value in Anthropic's example request is:

```
anthropic-version: 2026-10-21
```

In curl that is written `-H 'anthropic-version: 2026-10-21'`. Her review can also confirm two conditions of the endpoint: the RBAC Groups API serves Claude Enterprise organizations only, and the target group must not be one provisioned by an identity provider (source type `"scim"`).